**The ASCII rule for `.ps1` files**

`.ps1` files, the PowerShell scripts in anthropics/financial-services, are to be kept pure ASCII, according to the repository's CLAUDE.md. In practice a contributor writes `--` and not the em dash `—`. The reason given is that the encoding problem caused by such characters is invisible on macOS and fatal on Windows. The repository's `check.py` script gates this rule.